Add a Telemetry Destination Workspace is the Claude API operation that adds one workspace to a telemetry destination's workspace list. The destination is an OpenTelemetry destination registered for the organization. The request is a POST whose path carries two identifiers, `destination_id` for the destination and `workspace_id` for the workspace being added:

```
POST /v1/organizations/telemetry_destinations/{destination_id}/workspaces/{workspace_id}
```